**Q: Reviewing a PR that puts `anthropic-workspace-id` into the client's `extraHeaders` for our Claude API PHP integration. Approve or push back? The key covers more than one workspace.**

Push back. In the Claude API PHP SDK, the tool runner and the Managed Agents methods send `extraHeaders` of their own, and those replace the ones on the client. The workspace header from the PR would be missing on exactly those requests.

Ask for a middleware instead: a function that receives each outgoing request, adds `anthropic-workspace-id`, and passes the request on. It is registered through `requestOptions: ['middleware' => [...]]` on `new Client()`. A header set this way applies to the whole client and also reaches the tool runner and the Managed Agents methods. Individual calls can still pick another workspace with `workspaceID:`, which wins over the middleware.